**Getting your own account onto a Telegram or Discord channel's allowlist**

To message Claude Code from Telegram or Discord, your sender ID has to be on the channel plugin's sender allowlist, which screens direct messages before they enter your session. The way onto that list begins in the chat app: message your bot with any text and wait for it to send back a code. Take that code to the Claude Code prompt and enter `/telegram:access pair <code>` for a Telegram bot or `/discord:access pair <code>` for a Discord bot. This exchange is called pairing. Channels are a research preview feature.